To learn which model may guide which, a developer of a subtitle editing suite plans to loop over every combination of model IDs, create a throwaway agent for each, and write down the ones that are refused.

The trial run is unnecessary. In Claude Managed Agents (beta), the guiding model is called the advisor, a model that the session's primary thread consults mid-turn. The pairs accepted for an agent and its advisor mirror the pairing table of the Messages API advisor tool (`advisor_20260301`). That table lists executor and advisor models. The agent's own `model` corresponds to the executor, and the `model` in the `multiagent` block's `advisor` member corresponds to the advisor.

The developer can look up the agent's model as the executor and choose one of the advisors it pairs with. Managed Agents validates the pairing when the agent is saved and answers an invalid one with a 400.